Priya maintains the build pipelines at a small logistics company. Before she lets an automated security scan run on her team's pull requests, she wants to read the instructions behind it.

For the Claude Security plugin for Claude Code, the file to read is `plugins/claude-security/skills/ci-review/SKILL.md` in the GitHub repository anthropics/claude-plugins-official. It defines the ci-review skill, which is the scan that the plugin's GitHub Action runs. The frontmatter, the block of settings at the top of the file, reads:

```yaml
name: ci-review
description: "The scan that the plugin's GitHub Action runs."
disable-model-invocation: true
allowed-tools:
  - Read
  - Glob
  - Grep
```

Priya can see there that `disable-model-invocation` is set to `true` and that three allowed tools are listed: Read, Glob and Grep.